A landscaping contractor asks Claude whether he will make payroll next month, reads the forecast and says it helped. He has not thought about getting it regularly.

This is the moment that the cash-flow-snapshot skill, part of Anthropic's Small Business plugin, sets aside for suggesting a schedule. The skill builds a 30/60/90-day cash flow forecast, and it tells Claude to offer monthly scheduling once, after a forecast the owner found useful. It supplies the wording:

```
Want this monthly, a few days before month end? That's when it's most useful,
and it's the same forecast you just got.
```

The offer gives the contractor its own reason for the timing and tells him that the output stays the same. If he declines, the skill has Claude leave it there for the session.